**Different emails in Slack and Claude: fixing a not-found session link**

Someone who uses one email address in Slack and another on their Claude account can't be matched by email, so a session link Claude posted may lead to a not-found page on claude.ai. Sending `@Claude` a direct message brings up a prompt to connect the Slack account, and claude.ai checks that connection before falling back to email. The person also has to be signed in with the account from the Claude organization paired with the workspace. These are the steps for fixing Claude Tag session links.